Say an early message in a conversation chose its own effort level, and that message has since been replaced by a summary. The choice no longer holds on the Claude API. A later message can set a level again; until one does, the order of precedence is the top-level value on the request first, and the model's default when that value is missing. The top-level value is `output_config.effort`, and the summary is the `compaction` block of on-demand compaction (beta `compact-2026-09-04`).